**Q: The Claude API's `cost_report` endpoint under `/v1/organizations` gives USD costs bucketed by day, right?**

That's correct. Get Cost Report, called as `GET /v1/organizations/cost_report`, returns a report of your organization's Claude API costs in USD, and those costs are aggregated into daily buckets. One detail to add: the beta API reference marks this endpoint [Legacy].

Take care not to confuse it with a similarly named path in the analytics group, `GET /v1/organizations/analytics/cost_report`. That one is named Get Cost Over Time, returns cost in USD over time across a date range, and is also labeled [Legacy]. The daily-bucket report of Claude API costs is the path without `analytics` in it.